# How to route session status events from Claude API webhooks

This procedure picks the session status events out of the Claude API's beta webhook payloads. The code is Python and operates on the JSON body after parsing.

1. **Open the envelope.** Each payload is a `BetaWebhookEvent` holding `type`, `id`, `created_at` and `data`. The outer `type` reads `"event"` on every payload, so route on the name in `data.type`.
2. **List the status names in full.** There are four: `session.status_rescheduled`, `session.status_run_started`, `session.status_idled` and `session.status_terminated`.
3. **Keep similar names apart.** `session.idled` is its own event type, separate from `session.status_idled`, so a handler registered for one does not match the other. `session.thread_terminated` concerns a session thread and is likewise outside the status group.
4. **Read the session from `session_id`.** Every status event carries this field. Avoid the `id` inside `data`, which is deprecated.
5. **Take the time from `created_at`.** This RFC 3339 string on the envelope gives the moment the event occurred.

```python
STATUS_EVENTS = {
    "session.status_rescheduled",
    "session.status_run_started",
    "session.status_idled",
    "session.status_terminated",
}

def route(event):
    data = event["data"]
    if data["type"] in STATUS_EVENTS:
        record_status(
            session=data["session_id"],
            name=data["type"],
            at=event["created_at"],
        )
```

In this code, `record_status` stands for your own application function. Payloads for other resources, such as `agent.updated`, pass through `route` without being recorded, because their `data.type` is not in the set.